Launch timelines shortened by more than half on some large products: that was one result of AI adoption reported from DoorDash, where Claude Code is used widely. To learn from such wins, the company looks for these pockets of success and asks the people involved to write up and publish what worked. The account comes from DoorDash co-founder Andy Fang, speaking with Anthropic's Boris Cherny, creator of Claude Code, in the interview series "Office Hours with Boris Cherny."